`gcp_service_account_key` is an `auth.type` for a Claude Tag Bundle credential in the beta Claude API. With it, Claude Tag gets an access token using a Google Cloud service-account key and sends that token. `scope` holds one or more OAuth scopes, separated by spaces. `subject` is the email address of the Google Workspace user to act as, and null acts as the service account. An Update Bundle Credential request that changes either field must also send `key`.

```json
{
  "auth": {
    "type": "gcp_service_account_key",
    "key": "<JSON key file>",
    "subject": null
  }
}
```